Code review on a moving company's quoting client turned up a gap: it works when every request succeeds and has no branch for anything else. The client drives a Claude Managed Agents (beta) session with async tools, the setting that lets an agent keep working while its tool calls run from short scripts that it writes. Such a client has four failure cases to cover:

1. A tool result fails to send, through a network error, a 429 or a 5xx status.
2. The event stream ends early, because it dropped or because the server ended it after several quiet minutes.
3. A model refusal or an error stops the agent while its scripts stay open, which can keep the session `running`.
4. The server closes a tool call, such as at an interrupt, while the client's code is still running it.

The reviewer asks for one test per case.